A company runs three thinking-free Messages API services: a spam classifier, a code-writing agent and a customer help chat. For the classifier and the agent, the recommendation is to move to Claude Sonnet 5.6, and a document pipeline would get the same advice. The help chat is different. Claude Sonnet 5.6 can't have thinking turned off, thinking takes time, and the first words of a reply can arrive later. Chat and support workloads should therefore be tested on Claude Sonnet 5.6 before they switch.